**A gap in the course materials index**

An online school indexes the lesson notes that instructors place in Claude projects. One note has stopped loading, and the developer wants the index to show at least something in its place.

The Compliance API returned a project-document-not-found 404 (`not_found_error`) for the `claude_proj_doc_...` ID. The first step is to list what the project holds now:

```text
GET /v1/compliance/apps/projects/{project_id}/attachments
```

A document absent from that list was deleted. When only metadata is needed, the document's `claude_project_document_uploaded` activity record in the Activity Feed can fill the gap. It shows who uploaded the document, when, and to which project. It does not show the document's name, so the placeholder row can carry the uploader, the date and the project, but its title cannot come from that record.